**Q: Our code is on GitHub Enterprise Server. Can we use PR Steward, and is there anything that would rule us out?**

GitHub Enterprise Server works: PR Steward supports repositories on github.com or on a connected GitHub Enterprise Server instance on port 443. You also need a Claude organization on a Team or Enterprise plan, where PR Steward is in public beta. Three organization configurations rule it out. PR Steward isn't available if your organization has Zero Data Retention enabled, has the HIPAA configuration applied, or uses customer-managed encryption keys. Any one of those three is enough, whichever GitHub host your repositories are on.